Viktor maintains an open-source library and works in his code editor all day. Three small things have caught him out: going back in a conversation ended a repeating task unnoticed, he couldn't tell which plugin versions he had, and he closed a suggested change without realizing it was never applied.

Claude Code 2.1.332 added something for each in VS Code. A warning now appears when restoring a conversation with `/rewind` in the side bar stops a self-paced `/loop`. The rows of Manage plugins now show the installed version. A notification now appears in more cases when closing a proposed diff, the view of a suggested edit, leaves that edit unapplied.

On 2.1.332, Viktor watches for the warning when he uses `/rewind`, opens Manage plugins to read versions, and checks for the notification after closing a diff.